A voice-interface designer is drafting how a spoken assistant should sound when someone is standing over a hot pan. One draft reads like a bare list of orders and another rambles. She looks for an example of a tone that a product team found right.

Gambit Robotics counted tone among its reasons for choosing Claude for its AI kitchen device, alongside reasoning and context. In Anthropic's case study, co-founder Nicole Maffeo said: "Claude's responses feel like a calm, competent sous-chef next to you, not a robotic checklist or a verbose explainer." Her description rules out both of the designer's drafts. Maffeo also gave her reason for caring about it: "That trust and clarity are critical when AI is guiding people in a physical environment."